**Do I have to tag it every time?**

Priya, a new marketing coordinator, types `@Claude` at the start of every Slack message she wants Claude to see, including follow-ups and private questions. She assumes untagged messages go nowhere.

With Claude Tag, most of those mentions are unnecessary. Claude replies without an @-mention in one-to-one DMs and in any thread it's already part of, unless that thread has been quieted. It also answers untagged channel and group DM messages when it judges that they warrant a reply.

The mention still matters in a channel. Claude reads channel messages and answers some of them on its own, so including `@Claude` guarantees a reply and is not a requirement for one. Priya can drop the tag in her DM and in ongoing threads, and keep it for top-level channel questions that must get an answer.